`/fork` in Claude Code creates a background copy of a conversation, and Claude Code instructs that copy to create a worktree of its own before making code changes, except when the copy edits in place. Outside a git repository the rule is narrower: only a copy moved out of a hook-created worktree gets the instruction, and with no `WorktreeCreate` hook the copy edits in place. Forked copies appear in agent view, which is in research preview.